Anthropic's 3-statement-model skill (model-builder plugin, anthropics/financial-services repository) defines a safe data entry process for Claude in five steps. First, identify the exact cells designated for input, which are usually highlighted or labeled. Second, enter historical data and verify that formulas calculate correctly for those periods. Third, enter the assumption drivers that feed forecast calculations. Fourth, review calculated outputs to confirm the formulas work as intended. Fifth, if a formula cell must be modified, document the original formula before changing it.